**Building a train-only file list for the analyzer**

Before the subagent that proposes edits to a Claude-powered app starts reading, someone has to decide which of last round's transcripts it may open. The allowed set is the train split and nothing more. Hand over either explicit paths or a scratch folder of copies, together with an order to leave the rest of `traces/` unread. The ids come from `_state.json.train_ids`, and each one is matched against filenames of this form:

```
vN/traces/<id>_rep<k>.json
```